A determined wrapper script can get around pattern matching, so a list of blocked commands cannot be relied on as a security boundary. What such a list does provide is protection from accidents: it stops an agent working in a loop from invoking a banned command by mistake. The Claude Code Migration Kit gives this warning about the deny rules in its own `settings.json` template, which it describes as guardrails.